**Q: My understanding is that the `strategic-brief` command in the claude-cookbooks chief of staff agent lays out a fixed structure aimed at a board audience. Have I got that right?**

You have. The `strategic-brief` slash command, defined in the Claude Agent SDK chief of staff example in Anthropic's claude-cookbooks repository, prescribes five headings in this order:

1. Executive Summary
2. Financial Analysis
3. Talent Perspective
4. Strategic Recommendation
5. Alternative Options

The audience is set by the command's last line, which reads: "Format for board-level presentation with clear sections and data-driven insights." Claude is therefore told both which parts to write and how to present them, namely in clearly separated sections, with insights backed by data, in a form suited to a board.